**Conversation edits that cannot be made append-only under preserved thinking**

On Claude API models with preserved thinking (Claude Fable 5.2, Claude Mythos 5.2, Claude Fable 5.1, Claude Mythos 5.1, Opus 5.5+, Sonnet 5.5+ and Claude Haiku 5.5), the `signature` of each `thinking` block records the system prompt, the tools and the messages that came before it. A harness that rewrites any of that material between requests invalidates the reasoning after the edit. Most such rewrites have an append-only form, meaning a way to get the same effect while leaving everything already sent unchanged.

A few shapes lack a natural one unless a newer beta is available. Keep-tail compaction, which keeps recent turns verbatim behind a summary, and background compaction have no natural append-only form without the `compact-2026-09-04` beta (on-demand compaction). Changing the definition of a tool while keeping its name, or using a connector that re-lists its tools, has none without the `inline-tools-2026-09-15` beta. A rename-and-withdraw form does exist on the tool side, but it is rarely worth the trouble. Check availability on your platform before planning around either beta.

For these shapes the fix is a decision, and the editing code stays as it is. The team measures what the edit costs and then picks a value for `prefix_mismatch_behavior`. The value `"error"` fails the request loudly and suits a system where a mismatch can only be a bug. The value `"drop_block"` gives up the reasoning after the edit point and keeps serving, which makes it usable as a stopgap. The choice is set explicitly, and the cause is written up as "measured and decided", with the setting and its cost, so that the next engineer does not argue it again.